The `predefined_agents` list under `subagents` can hold a low-cost worker and `{"type": "self"}` together in Claude Managed Agents (beta). The worker is first created as its own agent with `client.beta.agents.create` in the Python SDK, and its ID then goes next to the `self` entry. The coordinator, the agent doing the delegating, keeps the ability to spawn copies of itself and gains a cheaper helper.

```python
multiagent={"type": "multiagent_20261001",
            "subagents": {"type": "enabled", "predefined_agents": [worker.id, {"type": "self"}],
                          "inline_agents": {"type": "disabled"}},
            "workflows": {"type": "enabled", "predefined_agents": [worker.id],
                          "inline_agents": {"type": "disabled"}}}
```